# Rollout checklist: Claude Code policy on a remote machine that has an MDM policy

This checklist is for an organization that delivers server-managed settings to Claude Code and has a remote machine with a mobile device management (MDM) policy for Claude Code. Users reach the machine through Claude Desktop SSH sessions, which run Claude Code there.

- [ ] **Put hook policy on the remote machine.** Claude Code in an SSH session reads that machine's managed settings, so hook policy goes there and not on users' computers.

- [ ] **Decide whether all managed sources should apply.** By default, Claude Code selects a single managed source by rank, and most keys in lower-ranked sources are ignored. To apply them all, confirm that merging is safe for your sources, then set `managedSourcesBehavior` to `"merge"` in the highest-ranked source that you deploy.

- [ ] **Add `managedSourcesBehavior` to the MDM policy as well.** A session can run without your server-managed settings, so the machine's policy needs the key too.

- [ ] **Configure any proxy first.** If the machine needs a proxy, set it up for Claude Code before the next step. Otherwise no session can start on the machine.

- [ ] **Refuse sessions that can't fetch your settings.** In the MDM policy, set `forceRemoteSettingsRefresh` to `true`.

- [ ] **Refuse sessions on other providers.** In the same policy, set `allowedProviders` to `["anthropic"]`. Sessions that use another provider, Amazon Bedrock for example, don't fetch your server-managed settings.

- [ ] **Tell terminal users.** The two refusal keys also apply when someone runs Claude Code in a terminal on the machine. Sessions with credentials that don't fetch your settings can still start.